**Going from 14-pixel to 21-pixel text on a Claude button**

Raising the text from 14 to 21 pixels multiplies the font size by 1.5, and nearly everything around the words follows: the logo grows from 20 to 30 pixels, the gap from 10 to 15, and the corner radius from 8 to 12. The border is still 1 pixel, and the focus outline keeps its original dimensions. This is the scaling rule of the Claude button in Claude Platform OAuth (a Beta Service, possibly unsuitable for production): all sizes track the font size apart from the border and the focus outline.